No amount of searching has helped the developer of a library catalog chatbot on Claude Platform find a way to start using the library's own cloud key for Claude's stored data. He has a key ready in AWS KMS and wonders whether the app is misconfigured without it.

Nothing is wrong with the app. Customer-managed encryption keys (CMEK), where Anthropic encrypts certain data at rest with a key held in the customer's AWS KMS, Google Cloud KMS, or Azure Key Vault, are optional. An eligible organization turns CMEK on by contacting its Anthropic account team, so that conversation is his next step. Setup on Claude Platform then requires the Organization Admin role. Before going ahead, he notes the commitments: an attached key can't be removed or replaced, and it protects only data written after it takes effect.